A communications writer at a relief agency is stuck on the opening line of a story about a project that used AI. Her first draft makes the software the hero.

Kristy Crabtree of the International Rescue Committee (IRC) recommends another framing for the humanitarian sector. She told Anthropic that instead of "AI did this thing," the story should be "health outcomes changed in this way, and AI was a part of that." Her example was the IRC's Burkina Faso pilot, where dashboards were built with Claude. Crabtree said having these visualizations made for better health outcomes there, and that this is the story to share. By her account, the prevention and response work on sexually transmitted infections (STIs) worked, and the IRC knew it worked because it had better visualizations.